# Working on code that lives on a build box

Priya writes firmware, and her repository sits on a shared build box. Every morning she copies the whole tree to her laptop so that Claude can help with it, and every evening she copies her changes back.

An SSH remote session in Claude Desktop makes the copying unnecessary. It is a Code session whose Claude Code engine runs on another machine that she reaches over SSH. The engine edits files, runs commands and sends model requests to the inference endpoint from the build box, while the session's interface stays in Claude Desktop on her laptop. A development server or a cloud workstation works the same way.

In Claude Desktop on third-party (3P), the feature requires version 1.40609.0 or later and an administrator who has allowed the host. Priya then picks the build box in Code's environment picker.